**Who makes What If the Tactician Built This, and is it one of those anonymous uploads?**

It isn't anonymous. What If the Tactician Built This is a plugin listed in the Claude marketplace on claude.com, and the listing credits it to Lex from SigmaStudioz. The listing also shows a developer tier for the plugin, and that tier is Verified. In the marketplace's terms, Verified plugins come from developers whose identity Anthropic has verified. The label therefore concerns who the developer is: Anthropic has verified the identity of the developer behind this plugin, which is aimed at negotiation strategy.